# Glossary: Claude features that depend on the Bedrock InvokeModel API

Amazon Bedrock's `bedrock-runtime` endpoint serves Claude through two APIs, InvokeModel and Converse. The entries below state which API each feature needs and on what conditions.

**Browser use toolset.** Enabled by an entry of type `browser_toolset_20260801` in the `tools` array of an InvokeModel request. Only select models support it.

**Compaction on demand.** A beta feature, on supported models, in which a request asks for a summary and the response holds one `compaction` content block. It runs on InvokeModel, not Converse. Each later request that includes the block must carry the `compact-2026-09-04` beta too.

**Computer use toolset.** Enabled by an entry of type `computer_toolset_20260801` in `tools`, through InvokeModel. Its supported models are the same as those of the browser use toolset.

**Mid-conversation system message.** A way to add system instructions after a conversation has started, available through InvokeModel on select models. Claude Sonnet 5 does not have it. On an unsupported model, use the top-level `system` field or migrate to a supported model.

**PDF support.** The exception in this list: PDF input works through both Converse and InvokeModel.

**Per-message effort.** A beta feature that changes effort mid-conversation, set through `output_config.effort` on a `role: "system"` message in an InvokeModel request. It has two requirements: the `mid-conversation-output-config-2026-07-01` beta and a model that supports it on `bedrock-runtime`. Without either one, the request can fail with the 400 error `messages.N.output_config: Extra inputs are not permitted`, where `N` is the index of that system message in `messages`.

**`system` parameter (Converse).** The top-level parameter through which Converse accepts system instructions. Adding instructions mid-conversation requires InvokeModel instead.